A dashboard, tracker or comparison view that should outlast a single session in Claude Cowork can be kept in the sidebar and reopened whenever it is needed. To bring it up to date, the user opens it and asks Claude for a refresh, and Claude pulls current data through the user's connectors, which link it to work tools. Views of this kind are known as artifacts.